During a code review at a logistics company, Tomás noticed that one service calling Claude sent an extra header with its requests and another service did not. He wanted to know whether the second service was broken and what the extra line controlled.

The line in question was `anthropic-version`, a header on the Claude Messages API endpoint `POST /v1/messages`. Its value is a string naming the version of the Claude API that the caller wants to use. The header is optional for this endpoint, so its absence in the second service is not in itself a mistake. If Tomás wants both services to state explicitly which API version they are written against, he adds `anthropic-version` to the second service's requests. It goes among the HTTP headers, separate from body parameters such as `max_tokens` and `messages`.